**Claude Docs, Slides, and Design leave beta**

Claude Docs, Slides, and Design are the tools for making documents, decks, and designs in Claude. Anthropic took them out of beta on October 8, 2026, and made them available on every Claude plan, including Free. In that announcement, Anthropic said people had made more than 45 million docs, decks, and designs in Claude since the three tools were introduced in every Claude conversation.